**Verifier patterns #4 and #18 in the math-olympiad skill**

Patterns #4 and #18 are two of the numbered checks that verifier agents run against proofs in the math-olympiad skill (anthropics/claude-plugins-official). Pattern #4 asks whether the theorem specializes to a famous object, such as ζ or quadratic reciprocity, and proves something open about it; if so, that signals a gap. Pattern #18 substitutes the proof's own intermediate identities into any "remaining gap". If doing so recovers the original claim, the argument is tautological.